**Q: Which integration approach for which platform? Zoom native SDKs.**

Three pairings appear in the SDK wrappers guide of the Zoom plugin, a partner-built Claude plugin in Anthropic's knowledge-work-plugins repository. On Windows, a C++/CLI wrapper exposed to C# serves WPF, WinForms and .NET apps. On Linux, native C++ serves desktop apps built with Qt or GTK. Also on Linux, direct C++ serves headless bots and server-side use. Because the native Zoom Meeting and Video SDKs are C++, only the Windows row involves a bridge to another language. A Linux Qt desktop app and a Linux headless bot both stay in C++, while a WPF app reaches the SDK through the C++/CLI wrapper.